The night before launch, an operations lead at a game studio looks at the address where her team's bot receives events from Zoom Team Chat. Nothing caps how many requests that address will accept, and she asks whether something should.

The Zoom plugin, a partner-built Claude plugin in the GitHub repository anthropics/knowledge-work-plugins, answers yes in the security best practices of its team-chat skill. Among its operational recommendations is this line: "Add rate limiting on your webhook endpoint." The webhook endpoint is the URL that receives the requests Zoom sends to the integration, and rate limiting means restricting how many requests are accepted in a given period. The operations lead would therefore have her team put such a limit on the bot's endpoint as part of running the Zoom Team Chat integration.